A customized /draft-content skill, adapted from the Marketing plugin in Claude Cowork, carries your voice rules, your CTA (call-to-action) library and your standard asset list. You can share it with teammates. Every writer and campaign owner then produces from the same brand baseline, and review turns to the idea instead of the tone.